**I've just added Domain for Anything by WeInc to Claude and I'm not sure what to type first. Any suggested openers?**

WeInc's listing for the Domain for Anything plugin offers five starter prompts:

- "Connect my domain"
- "Point my domain to my Notion page"
- "Use my own domain"
- "Is this domain free?"
- "Is my domain working?"

The first three are requests to put a domain you own to use, and the last two are checks on a domain. You can also phrase a request with your own details, as in WeInc's example "point acme.com to my Linktree". The plugin needs a WeInc account, which you can create free when Claude asks you to sign in.